Limitations focus resourcefulness, so a research project gains creativity from a constraint; the constraint should be the choice where the scientist holds an advantage; and tools should not be forced into problems they don't fit, a principle called technique-application match. These ideas come from the Parameter Fixation Strategy skill in Anthropic's bio-research plugin, which lists them with its One Parameter Rule of fixing a single meaningful constraint and leaving the other project choices flexible.